**Scope or role: which one actually decides what a federated Anthropic token can do?**

Both, and the token gets only their overlap. In Workload Identity Federation, the rule's `oauth_scope` is a ceiling that the minted token can never exceed. The target service account's `organization_role`, either `developer` or `admin`, determines which scopes the rule can grant. Effective permissions are the intersection of the rule's scope and the account's role.

| Rule `oauth_scope` | `organization_role` | Result |
| --- | --- | --- |
| `workspace:developer` | `admin` | Claude API access in the rule's workspace only |
| `org:admin` | `admin` | Full Admin API access, apart from a few requests |

In the first row the scope caps the token below the role. The second row needs the `admin` role, because a rule granting `org:admin` must target such an account.